A tea importer produces harvest-region climate summaries from a Java service and a PHP storefront. Both occasionally publish half a summary, and staff rerun the job by hand with a bigger limit.

The tool runners in the Java and PHP SDKs (beta) can do this retry inside the loop. When a response stops at the token limit, raise `max_tokens` through the setter: `setNextParams()` in Java, `setMessagesParams()` in PHP. The setter makes the runner skip its automatic append, so the truncated message is discarded and the next iteration retries with more room.

The standard pattern begins at 1024 tokens and sets a ceiling of 8192. Each retry uses the smaller of double the current value and the ceiling:

```java
long doubled = Math.min(current * 2, ceiling);
```

```php
$doubled = min($current * 2, $maxTokenCeiling);
```

Once the current value reaches the ceiling, break out of the loop and accept the truncated response.